At $10 / $50 per million tokens, the rate Anthropic charged for Claude Fable 5 carried over unchanged to the next release. A team moving up from Fable 5 therefore sees those same two figures on its successor. The models priced this way are Claude Fable 5.1 and Claude Mythos 5.1, the latter shipping for Project Glasswing participants.